**Two `api.anthropic.com` errors in console-managed Claude Desktop**

"Can’t reach api.anthropic.com" appears in Claude Desktop deployments managed by the Enterprise Admin Console, which hosts Claude Desktop 3P settings, and the fix is to restore access to that host. The app retries in the background, and it retries immediately if the user quits and reopens it.

"Couldn’t load your organization’s configuration" calls for a different check. Look for a proxy or web filter that answers in place of `api.anthropic.com`, for example with a 403 block page.